**Q: Org Owner. Need our server in the MCP Registry under the org's namespace today. Options?**

There are two, and both can prove your organization role to the official MCP Registry (in preview). The first is GitHub Actions, which publishes via OIDC. The second is a GitHub Personal Access Token passed to the `mcp-publisher` CLI:

```bash
mcp-publisher login github --token <YOUR_TOKEN>
```

The token must be able to read your organization role: `read:org` on a classic token, or Organization permissions → Members → Read-only on a fine-grained one.

Plain `mcp-publisher login github` won't do. Its interactive device flow cannot currently see organization memberships and grants only your personal namespace, a limitation that doesn't affect the GitHub Actions path. On either route, publishing under `io.github.<orgname>/*` requires you to be an Owner of the organization.